**Auto-connect with your identity provider** (`oauth.enterpriseManaged`), a no-click sign-in switch for managed MCP servers in Claude Desktop 20.10192.0 or later, starts with an OAuth client registered at the connector's service. In the server's entry, fill in **Client ID**, a single **Authorization server** entry, and **Scope** with at least one scope of the service's API. Leave **Tenant ID** empty. Claude Desktop doesn't load an entry that misses one of these.